**KMS key, IAM roles and bucket name: tied to one organization**

The KMS key, the IAM roles and the name of a customer-owned Amazon S3 bucket should be regarded as bound to your organization from the time a workspace has used that bucket with Enterprise Frontier Safeguards (EFS, in beta). Keep this in view when you stop using the bucket and delete its External Storage, which is Anthropic's record of it.